A gardening app asks Claude Opus 5.6 about the weather in Paris. The model reasons, requests a lookup through `weather_tool`, and stops. The developer has the temperature and needs to hand it over so the answer can finish.

With the Anthropic Python SDK, she builds one `tool_result` block for each `tool_use` block in the first `response`, linking them by ID. A second call then repeats `model`, `thinking` and `tools`. Its `messages` list holds the original question, the assistant's unmodified content and the results. Passing the content whole preserves any `thinking` blocks, which the Claude API requires for the last assistant message during tool use.

```python
tool_results = [
    {"type": "tool_result", "tool_use_id": block.id,
     "content": "Current temperature: 72°F"}
    for block in response.content
    if block.type == "tool_use"
]

continuation = client.messages.create(
    model="claude-opus-5-6",
    max_tokens=16000,
    thinking={"type": "adaptive", "display": "summarized"},
    tools=[weather_tool],
    messages=[
        {"role": "user", "content": "What's the weather in Paris?"},
        {"role": "assistant", "content": response.content},
        {"role": "user", "content": tool_results},
    ],
)
```